**Postmortem: a staging rollout blocked by the wrong Okta authorization server**

**Summary.** A team connecting an Okta service app to the Claude API through Workload Identity Federation (WIF) could obtain tokens from Okta, yet every exchange for an Anthropic access token failed.

**What the team saw.** Each attempt returned HTTP `401`, error type `authentication_error`, message `Authentication failed`. Engineers spent time rereading that response, which is opaque. The deny reason is found elsewhere, on the Claude Console's authentication history page (`https://platform.claude.com/keys/workload-identity?tab=history`).

**Root cause.** The workload requested tokens from the Okta org authorization server at `/oauth2/v1/token`, and the federation issuer (Anthropic's record of the identity provider) was registered with no server ID in its URL. The org authorization server is not usable for WIF, because Okta publishes no signing keys for its tokens. An `issuer_url` mismatch is the most common Okta-side reason for a failed exchange.

**Fix.** The team moved to a custom authorization server and registered a URL that includes the `/oauth2/<auth-server-id>` path:

```json
{
  "name": "okta-prod",
  "issuer_url": "https://acme.okta.com/oauth2/aus1a2b3c4d5e6f7g8h9",
  "jwks": { "type": "discovery" }
}
```

**Secondary finding.** While debugging, an engineer had removed `subject_prefix` from the federation rule's `match` block to rule it out as a cause. Every service app under one Okta authorization server has the same issuer, so a rule without `subject_prefix` matches all of them. Any team able to register a service app on that server could have obtained a federated Anthropic token. The field was restored with the app's Client ID before the rollout resumed.